Cutting off a compromised iPhone or Mac app from the Claude API means ending both the tokens devices already hold and their ability to get more. One Claude Console action does both for apps that authenticate with App Attest, and it serves equally for an app being retired. There is no undo, so a team that wants access again must register afresh and update the app with the new registration's client ID. The action is revoking the app integration.